`max_tokens_to_sample=` was a parameter of `client.completions.create()` in the `anthropic` Python SDK 0.x. Since 1.x removes that method, calls move to `client.messages.create()`, where the parameter is named `max_tokens=`. The `stop_sequences=` argument carries over without a change.

```python
# 0.x call: max_tokens_to_sample=256
message = client.messages.create(
    model="claude-opus-5-6",
    max_tokens=256,
    messages=[{"role": "user", "content": "Why is the sky blue?"}],
)
```